Property managers skim tenant-maintenance summaries each morning, and lately they say they have to read each one twice. The developer's instinct is to add a paragraph to the system prompt demanding clarity. Before doing so, she rereads the prompt and finds a line from long ago telling the model to skip articles and grammar to keep things brief.

With Claude Opus 5.6, the fix for writing that is hard to follow is to take such lines out. Outdated style rules, such as ones that tell the model to drop grammar for brevity, should be removed from the system prompt. In Anthropic's testing, Claude Opus 5.6 wrote more naturally without them, which made its writing easier to read.

The edited system prompt should be used in new conversations only. Changing it in a conversation that has already started can return a 400 error.